**Looping links, stale mounts and blocked directories**

Three filesystem problems are among those that can keep Claude Code from checking a plugin path. A symlink that loops or refers to itself produces `ELOOP`; a self-referring link should be deleted or swapped for a real folder. A network mount gone broken or stale shows up as `EIO` or `ESTALE`, and remounting the share is the fix. A parent directory you can't traverse yields `EACCES`, solved by restoring your execute permission on the directories above the path. Each code appears in the `path couldn't be checked` message.